A gene expression analyst receives amplification results from three collaborating labs, each with a different thermal cycler and export. He needs to pair each file with the right parser.

The instrument-data-to-allotrope skill in Anthropic's Bio-Research plugin lists four qPCR/PCR instruments with native parsers in the allotropy library, each identified by a Vendor enum value. Applied Biosystems QuantStudio is `APPBIO_QUANTSTUDIO` with .xlsx. Applied Biosystems QuantStudio Design & Analysis is a separate entry, `APPBIO_QUANTSTUDIO_DESIGNANALYSIS`, with .xlsx or .csv. Bio-Rad CFX Maestro is `BIORAD_CFX_MAESTRO` with .csv or .xlsx, and Roche LightCycler is `ROCHE_LIGHTCYCLER` with .txt. Since both QuantStudio entries accept .xlsx, he has to know which product made such a file. A CFX Maestro .csv converts to ASM, the Allotrope format, this way:

```python
from allotropy.parser_factory import Vendor
from allotropy.to_allotrope import allotrope_from_file

asm = allotrope_from_file("data.csv", Vendor.BIORAD_CFX_MAESTRO)
```